**No mixing of partial settings between groups in Claude Desktop 3P**

Suppose a user's first-ranked group policy sets one part of the OpenTelemetry settings and the second-ranked policy sets another part. The second policy's value isn't used: the first policy claims the whole setting, and its gaps are filled from the organization-wide configuration. The Enterprise Admin Console applies this single-policy rule to five areas when ranking permission policies: OpenTelemetry settings, token limit, banner, Auto mode rules, and Claude.ai data import settings.